**Seeing who sent a message between Claude Code sessions**

A message arriving from another Claude Code session used to show up as a collapsed line. Since August 11, 2026, both its sender and its text appear inline. When you message a Remote Control session on a different machine, that session sees your Remote Control session name in the sender position. Both changes came in Claude Code 2.1.228 as improvements to cross-session messages.